Hannah's agent reads product reviews and is supposed to hand back a rating, a category and a summary for her database. She asks for JSON in the prompt, extracts it with regular expressions, and checks the keys herself. The agent runs on an early release of the Python Claude Agent SDK.

Structured outputs fit her need. Version 0.1.7 of the Python SDK added structured outputs support, which let agents return validated JSON matching the developer's schema. A schema describes the fields and types that the JSON must have.

Her first step is to reach that release:

```bash
pip install "claude-agent-sdk>=0.1.7"
```

Hannah then describes the rating, category and summary in a schema and uses structured outputs, so that the agent's result is validated JSON in that shape.